Parsing JSON from Claude Sonnet 5.6 without first reading the stop reason is risky, even with structured outputs or strict tool use in place. Occasionally a response won't conform to the schema, and code needs a failure path ready before it parses the output or executes a strict tool call. On Amazon Bedrock the mismatch surfaces as an error. Otherwise it can be signaled by a stop reason that Claude Sonnet 5.5 never sends: `schema_enforcement_failed`.